Could remembering past conversations reinforce harmful patterns, produce over-accommodation, or help people get around safeguards? Anthropic says it tested those questions, as part of work across sensitive wellbeing-related topics and edge cases, ahead of a rollout to Pro and Max plans announced on October 23, 2025. The company found places where Claude's responses needed refinement and responded with targeted adjustments. The feature under test, and the one adjusted, was memory in the Claude app.